Every tool on the MacBooks at a music-licensing startup arrives through the same package manager, and the engineer who maintains the setup list would like Anthropic's command-line tool to follow suit before the team tries Claude Managed Agents (beta). The `ant` CLI has a Homebrew route for macOS:

```bash
brew install anthropics/tap/ant
```

It is one of three ways to install `ant`. A curl script covers macOS, Linux and Windows Subsystem for Linux (WSL), and `go install` builds the CLI from source, provided Go 1.26.11 or later is present. Homebrew is offered for macOS, so it suits the MacBooks, while the one teammate on Linux gets the curl script or the Go route in the setup list. With `ant` installed, `ant auth login` signs each developer in for local development.